**When an `ant` request goes somewhere other than Amazon Bedrock**

Setting a Bedrock region with `ANTHROPIC_BEDROCK_REGION` or `--bedrock-region` does not guarantee that the `ant` CLI calls Claude on Amazon Bedrock, because four groups of settings outrank the region and can redirect the request. Keep these unset for Bedrock calls:

- `ANTHROPIC_API_KEY` and `ANTHROPIC_AUTH_TOKEN`
- An `ant` profile chosen with `--profile` or `ANTHROPIC_PROFILE`
- Variables for Workload Identity Federation
- Settings that belong to other cloud platforms